**Briefing: the MailerLite plugin for Claude**

MailerLite appears in the Claude marketplace as a plugin under the tagline "Turn Claude into your email marketing assistant". Its listing says that a user who connects Claude with MailerLite can build email, analyze campaign performance, manage subscribers and do more besides, and that all of this is done with natural language prompts.

**Scope.** The listing names 24 tools. They fall into three areas: subscribers (imports included), campaigns and groups. The subscriber area is the largest of the three, with nine tools, while campaigns have eight and groups have seven.

**Subscriber tools.** Eight tools carry the word "subscriber" as their main subject. Four of them begin with a verb for reading:

- `get_subscriber`
- `list_subscribers`
- `get_subscriber_activity`
- `get_subscriber_count`

Two begin with a verb for adding or changing:

- `add_subscriber`
- `update_subscriber`

The last two begin with a verb for removal:

- `delete_subscriber`
- `forget_subscriber`

The ninth tool in this area is `get_single_import`, which is the only one of the 24 with "import" in its name.

**What the listing leaves open.** Each tool is given by name alone, with no parameters or description. The listing therefore shows `delete_subscriber` and `forget_subscriber` as two separate tools but does not explain how they differ.